The `/ai-inventory` skill belongs to the ai-governance-legal plugin in Anthropic's claude-for-legal GitHub repository. It keeps a per-system inventory under the EU AI Act, recording each AI system's role (such as provider or deployer) and risk tier (such as high-risk or minimal). The skill sets four guardrails for Claude: never classify silently, keep `[verify]` tags in outputs, flag substantial modification of a system, and don't declare obligations from a table.